A university library's developer is building a catalog of Claude's settings in all Slack channels. He has the workspaces, and his draft passes each record's `id`, the one starting with `slws_`, to the channel listing.

That is the wrong identifier. With the Claude Tag API (beta, Claude Enterprise organizations only), the sequence is:

1. Call List Slack Workspaces with `include_inherited` set to `true`, so that values from higher levels are included.
2. For every workspace, call List Slack Channels, again with `include_inherited` set to `true`. Identify the workspace by Slack's own ID, found in `slack.workspace_id`, a value like `T01ABCD2EFG`.

That field is `slack.workspaceId` in Java, `slack.workspaceID` in PHP, and `Slack.WorkspaceID` in C# and Go. He must read every page of both lists. The lists hold only channels that are set up; any other channel follows its workspace.